The lead-finder skill in Anthropic's Small Business plugin assigns lower values on its 0 to 10 signal scale, which rates evidence of current activity at a prospect, to three weaker cases. Seasonal timing that matches the company's buying cycle scores 6, since it is the right time but there is no specific trigger. A recent website or brand refresh scores 5, because it shows investment but is weak evidence of need. When nothing is found, the score is 2, which the scoring guide describes as "Not disqualifying, just cold."